When the goal is to look up, change or remove one particular member of a Claude API workspace, the request names both the workspace and the user in its path: `/v1/organizations/workspaces/{workspace_id}/members/{user_id}`. A removal is sent as `DELETE` and is called Delete Workspace Member. A change is sent as `POST` and is called Update Workspace Member. A lookup is sent as `GET` and is called Get Workspace Member.